The `VideoGrid` React example, from the video-rendering guide in the Zoom plugin for Claude, picks one quality level for all of its tiles based on how many participants have video on. With four or fewer, every tile renders at `VideoQuality.Video_360P`. Above four, the tiles use `VideoQuality.Video_180P`. Both values come from the `VideoQuality` enum of the Zoom Video SDK for Web, and the result is passed to each tile as its `quality` prop.

```typescript
const quality = participants.length <= 4 
  ? VideoQuality.Video_360P 
  : VideoQuality.Video_180P;
```